**A 403 error when continuing a conversation**

Getting a 403 while picking up an existing conversation can mean that the conversation came from a different organization than the one your credential belongs to. No particular model is required for this to occur. There are two ways forward: use a credential issued by the originating organization, or begin a fresh conversation when that organization is out of reach. The behavior applies to Claude Code and the Claude Agent SDK.